Before loading anything, a data engineer called Olu has to design a database table for the descriptive details of items saved in Claude chats. He needs the full list of columns, and he wonders whether to add a large text column for the body.

The Claude Compliance API returns these details as an `ArtifactRetrieveResponse` object from `GET /v1/compliance/apps/artifacts/{artifact_version_id}`. The object holds artifact version metadata in eight fields:

```
id: string
artifact_type: string or null
claude_chat_id: string
created_at: string
md5: string
size_bytes: number
title: string or null
version_id: string
```

Eight columns cover the whole object. No field carries the artifact body, because `ArtifactRetrieveResponse` is metadata only. If Olu later wants the body as well, he fetches it from the sibling `/content` endpoint.